As an extension of self-hosted sandboxes, self-hosted Claude Managed Agents hands you one more part to run. Self-hosted sandboxes put the workspaces for an agent's tools on your side, while the service and the model stay with Anthropic. Self-hosted Managed Agents adds the service: the API, the agent loop, and the storage for agents, sessions, and session history. Among the three options (cloud sandboxes, self-hosted sandboxes, and self-hosted Managed Agents), it alone lets the model run at a provider that you choose, with Anthropic still available.